# Review comments on a PR Steward runbook

PR Steward is the Claude Code feature that pushes fixes to GitHub pull requests, paid for with usage credits. A teammate proposed this runbook:

```text
1. To halt a bot, remove it from bot_authors. Everything stops at once.
2. To stop being billed, turn usage credits off.
3. A repository's monthly spend limit is a hard ceiling.
4. After raising that limit, work resumes immediately.
5. "Steward cannot start on pull requests": reinstall the app.
```

**Line 1.** Removing a bot from `bot_authors` in `.claude/skills/steward/SKILL.md` on the default branch only prevents new starts, and it can take up to five minutes. Pull requests labeled `claude-pr-steward-watching` keep getting work until someone removes the label or comments `@claude stop`.

**Line 2.** Please delete this. Billing continues while usage credits are turned off.

**Line 3.** Spend can pass this limit. PR Steward stops starting on more pull requests in the repository, but on existing ones it keeps going, including on new pushes and comments, and pauses only after a quiet period on each. In a self-hosted environment it stops instead, and spend can pass the limit there too. Work covered by promotional credits continues beyond the limit.

**Line 4.** A paused PR Steward waits for the next push or comment after the limit is raised or the month's spend resets. A stopped one in a self-hosted environment needs a person with write access to start it.

**Line 5.** That message on the **Claude Ship** page means that no usage credits are left to spend, so PR Steward doesn't start. The remedy is to add usage credits or raise the limit on the **Usage** page.